**Conversational block signals in Claude Code auto mode**

The auto mode classifier in Claude Code, the model that checks actions before they run, treats a boundary you state in the conversation as a block signal. An example of such a message:

```text
don't push until I've reviewed
```

Two limits apply. The classifier is still a model reading the transcript, and the sentence can get lost when Claude Code compacts the conversation. For a restriction that matters, write a deny rule, which holds in every permission mode, including auto mode.